**Managing Claude Platform resources as code**

Teams that want to define their Claude Platform resources in code gained an official way to do so on Dec 3, 2026. On that date the Claude changelog reported a beta release from Anthropic that brings both organization resources and Claude Managed Agents resources under Terraform. The tool that does this is called the Anthropic Terraform provider, and its status at the announcement was beta.